**A Java service where only the Claude calls go untraced**

An airline's rebooking backend is a large Java project with many dependencies. Its team registers a tracer provider, the OpenTelemetry object that creates spans and passes them to an exporter. The Anthropic Java SDK sends no spans to it.

A version conflict explains this. Some other dependency in the project has set `opentelemetry-api` to a release older than 1.57.0. The problem can show itself in two ways: the Java SDK fails to deliver spans to the registered tracer provider, or it fails to send trace context to the Claude API, which normally travels in headers such as `traceparent`.

The remedy is the same for either symptom. Check which version of `opentelemetry-api` the build ends up using, and upgrade it to 1.57.0 or later.